**What Litmus MCP lets Claude do**

Litmus MCP, a plugin on the Claude marketplace, gives Claude access to a user's Litmus Edge deployment, according to its listing. Five kinds of access are named there. Claude can browse DeviceHub devices and tags, read real-time and historical process data, manage Digital Twins, inspect system health, and reach the full Litmus SDK surface. These capabilities are provided through a Litmus MCP Server that the user runs on their own network.